**Token exchange in Anthropic's Microsoft 365 connector service**

Anthropic's Microsoft 365 connector service is the hosted component of the remote Microsoft 365 connector for Claude Desktop on 3P. On each request, the service receives the desktop app's delegated access token. It exchanges that token on-behalf-of the user for a short-lived Microsoft Graph token, and it performs the Graph calls for the signed-in user. Two tokens are therefore involved in a request, the desktop's access token and the Graph token, and neither one is persisted server-side beyond that request.